**What Claude Desktop's saved bootstrap record leaves out**

The saved bootstrap record, which a Claude Desktop device keeps from the last response it applied from the organization's bootstrap server, holds no credentials and no MCP servers. It also omits other lists, such as the folders the app may use, and doesn't say whether the Claude and Code tabs are available. Inference provider settings are absent, with two exceptions that are only marks: one that the server named a different inference connection from the device's own, and one that the server named the Claude API as the inference provider.